While reviewing a pull request, Ingrid notices that a junior colleague has the ID of one Zoom event sign-up and has written a comment asking how to subscribe to it and how to remove it.

The Zoom Marketplace API has a path for acting on a single event subscription by its ID. According to the Zoom plugin's reference in Anthropic's `knowledge-work-plugins` repository, it takes two methods:

```
PATCH  /marketplace/app/event_subscription/{eventSubscriptionId}
DELETE /marketplace/app/event_subscription/{eventSubscriptionId}
```

PATCH subscribes an event subscription, with the operation ID `subscribeEventSubscription`. DELETE deletes an event subscription, with the operation ID `deleteEventSubscription`.

Ingrid adds a caution to her review. A DELETE sent to `/marketplace/app/event_subscription` without the ID is a different operation, `unSubscribeEventSubscription`, which unsubscribes an app event subscription. To delete one, the `{eventSubscriptionId}` belongs in the path.